**Compliance Access Key**

A Compliance Access Key, which has the form `sk-ant-api01-...`, is the only key type accepted by the Claude Compliance API directory endpoints (organizations, users, roles, groups) and its effective-settings endpoint. The key is created in claude.ai. If the parent organization is enrolled in Centralized Management, it is created at admin.claude.com. An Admin API key (`sk-ant-admin01-...`) is a different key type, and calls to these endpoints made with one return 403 Forbidden.